A graduate student named Tomasz has a freshly wiped laptop and wants to know what must be on it before he links a chat bot to his coding assistant.

For the Telegram plugin for Claude Code, the listed prerequisite is Bun. The plugin works through an MCP server, the program that logs into Telegram as a bot and forwards messages to the Claude Code session, and that server runs on Bun. Tomasz therefore installs Bun first, with this command:

```sh
curl -fsSL https://bun.sh/install | bash
```

With Bun in place, he can move on to the setup steps of `telegram@claude-plugins-official`, which begin with creating a bot through BotFather on Telegram.